Meir Amiel of Salesforce set two requirements for an architecture of frontier-model safeguards in his December 18, 2026 interview with Anthropic. The first is safeguards against the most serious risks that come with frontier models. The second is protection for what customers are accountable for every day: the privacy of their data, their regulatory obligations, and their ability to run, audit, and attest to their own controls. Amiel said, "The architecture has to deliver both at equal weight."